A fitness app's ops bot posts to the team chat whenever someone aborts the bulk workout-plan job. The first message it sent read "Status: canceling", and a colleague asked whether the abort had been written wrongly, since the word looked unfinished.

That output is the expected one. The job uses the Message Batches API, which processes Messages API requests asynchronously. Right after a cancel call in the Claude Java SDK, the `MessageBatch` that comes back shows the processing status `canceling`:

```java
MessageBatch canceled = client.messages().batches().cancel(batch.id());
System.out.println(canceled.processingStatus()); // canceling
```

The bot can post that value as confirmation of the call. To follow the batch afterwards, it fetches a fresh copy with `client.messages().batches().retrieve(batch.id())`. Because `processingStatus()` returns a class and not a Java enum, comparisons use `equals`, as in `batch.processingStatus().equals(MessageBatch.ProcessingStatus.ENDED)`.